Someone who needs a performance review template, or help structuring feedback, can type the slash command `/performance-review` and add an employee name or a review cycle as its argument. The command handles an employee's self-assessment, a manager's review and preparation for calibration. Behind it is the `performance-review` skill, which belongs to Anthropic's human-resources plugin and is stored at human-resources/skills/performance-review/SKILL.md in the anthropics/knowledge-work-plugins repository on GitHub.